A Windows developer wrote a rule so Claude Code could work in its temporary folder, copying the abbreviated folder path that his machine reported. After an update, the rule seems to have stopped matching.

His `%TEMP%` has a short name in the 8.3 format. On Windows, Claude Code 2.1.339 (December 7, 2026) changed its temp paths to long names where `%TEMP%` has such a short name. A rule or script written only with the short form may therefore not line up with the paths that Claude Code uses.

The fix is to add the long path. Hooks and permission rules that name the short path should name the long one too, so he keeps the existing entry and adds its long-name counterpart. The change concerns Windows machines where `%TEMP%` has a short (8.3) name.